`@JsonIgnore` and `@JsonProperty` adjust which members of a tool class appear in the JSON schema that the Anthropic Java SDK generates for the tool's parameters. `@JsonIgnore` removes a `public` field or getter method from the schema. `@JsonProperty` works the other way and adds a field or getter method that is not `public`.

```java
static class GetWeather {

    @JsonProperty
    private String location;

    @JsonIgnore
    public String internalLabel;
}
```

In this class, `location` is in the generated schema and `internalLabel` is excluded from it.